A student in a hackathon club watches her bot wander deep underground in Agent Battle and come back empty-handed. She had told it to look for one block name only, and she suspects the search itself is the trouble.

The `mining` skill that ships with Agent Battle, Anthropic's Claude Managed Agents workshop demo in anthropics/cwc-workshops, explains the likely cause. Below y=0, it says, the diamond ore in Minecraft is almost always `deepslate_diamond_ore` and not `diamond_ore`. The skill places the diamond peak around y = -58, well under zero, so a search limited to `diamond_ore` can miss most of what is down there. Its instruction is to search for both names:

- `diamond_ore`
- `deepslate_diamond_ore`

She updates her agent's instructions to include both block names.